A second-year graduate student has spent an afternoon brainstorming thesis topics and worries she will walk away with scattered notes and nothing to show her advisor. The Intuition Pumps for Scientific Problem Ideation skill addresses this by specifying a written end product. It is a reference file, `01-intuition-pumps.md`, inside the scientific-problem-selection skill of Anthropic's bio-research plugin, and "intuition pumps" are its systematic prompts for generating research ideas. The file tells Claude to finish the session by producing a 2-page Problem Ideation Document. Page 1, Core Idea, sets out what the project is and why it matters. Page 2, Critical Analysis, examines the project's parameters, assumptions, fallback plans, literature and first steps. She would leave with one page describing the idea and one page testing it.